`data` with zero elements does not signal an error when the Compliance API Activity Feed is filtered for `org_security_control_attestation_updated`. These Security posture activities appear only once an attestation, a person's recorded statement about a security control, is made or changed. A test takes three steps. Confirm that the organization has Security posture activities, ask someone to attest to a control, and send the request again after a while.